**Q: Computer use and browser use toolsets: which Claude models? And does Google Cloud need a different tool definition?**

The two toolsets, `computer_toolset_20260801` (computer use) and `browser_toolset_20260801` (browser use), became available for the same five models:

* Claude Fable 5
* Claude Mythos 5
* Claude Opus 5
* Claude Sonnet 5
* Claude Opus 4.8

They reached the Claude API on August 19, 2026, and Google Cloud a day later, on August 20, 2026, with that same model list on both platforms.

No separate definition is needed. Requests on Google Cloud use the same `tools` entries as requests on the Claude API, so the entry that you wrote for either toolset carries over from one platform to the other.